Nadia, a backend engineer, wants a small ready-made codebase to use as example data while she works through the Claude Managed Agents cookbooks. Claude Managed Agents is Anthropic's hosted runtime for stateful, tool-using agents. She would like a sample with several business areas and written rules for its code.

The `anthropics/claude-cookbooks` repository on GitHub includes one, called tinyshop, in its `pr_review` example data:

```
managed_agents/example_data/pr_review/tinyshop
```

It is a small shop service covering a catalog, stock, orders, coupons, payments, shipping, emails and reports. The rules the code must keep are written in `RULES.md`, so Nadia reads that file first.

She then follows the code's structure. `tinyshop.app.build_shop()` wires the parts together, and `tinyshop.api.handle()` is the way in. Everything lives in memory in `tinyshop.store.Store`, which can be saved to JSON and loaded again.